# Design review: a Claude API support agent that only has bash

**Proposal under review.** A customer support agent on the Claude API has one tool, bash. To send a message to a customer, Claude emits a command of this form, and the harness (the application code that handles tool calls) runs it:

```
bash -c "curl -X POST ..."
```

The product team wants a person to approve outgoing messages. It also wants the agent's questions to appear as a dialog with choices.

**Comment 1: the approval policy has no hook.** Claude doesn't know this application's approval policy, security boundary or UX surface. It emits calls, and their shape decides what the harness is able to do with them. The command above is not easy to gate. Sending a message is hard to reverse, as are external API calls and data deletion, which makes it a natural candidate for user confirmation. Add a `send_email` tool, which is easy to gate.

**Comment 2: what promotion provides.** With a dedicated tool, the harness receives typed arguments for one specific action. That gives it a place to intercept the send, hold it for approval, display it, or audit it.

**Comment 3: questions need their own tool.** Actions that benefit from custom UI are also worth promoting. Claude Code offers a precedent: asking a question is a tool there, which lets it render as a modal, present options, and keep the agent loop blocked until an answer arrives.